Priya's online stationery shop uses Zoho for both accounting and customer support tickets. She assumes that one company identifier works across both and that her support tool might contribute to the money figures in Claude's overview.

The business-pulse skill in Anthropic's Small Business plugin keeps the two apart. For Zoho Books, the accounting ledger, every call takes an `organization_id`, and that value comes from `list_organizations`. This holds for calls such as `list_bank_accounts` and `list_invoices`, which supply the Cash & Finance section.

Zoho Desk is a separate connector with a separate organisation ID. It feeds the pulse's support section and not Cash & Finance. In Priya's case, her cash, revenue and receivables figures rest on the Zoho Books `organization_id`, while her Zoho Desk data, under its own ID, appears only in the support part of the pulse.